Renaming a field, deleting one, giving it a different type, introducing a field that is required, or changing what existing behavior means can each make working implementations of a Model Context Protocol (MCP) extension fail or act incorrectly. That effect on existing implementations is the test, so the five cases are examples and other modifications with the same result also qualify. In the MCP extension lifecycle, any such modification is called a breaking change.